`page` (`Page` in the C# and Go SDKs) is the parameter that carries a cursor into the next list request of the Claude Tag API, which is in beta for Claude Enterprise organizations only. Its value is the previous response's `next_page`, copied exactly: cursors must not be parsed, modified, or constructed. Leave the other query parameters as they were, since changing `include_inherited`, the switch between stored and inherited values, returns `400`. Paging is complete when a response has `"next_page": null`.